**Q: Beyond generic search and stats, which purpose-named order queries ship with the Commerce Layer Metrics MCP server?**

The Commerce Layer Metrics MCP server, the Claude marketplace plugin with tools for the Commerce Layer Metrics API, includes six specific order query tools.

Three have names that group by an attribute: `orders-by-bundle`, `orders-by-currency` and `orders-by-day`. Two are named for recent orders: `latest-archived-orders` and `latest-placed-orders-from-customers-with-specific-email-domains`. The last, `orders-associated-with-a-specific-promotion`, is named for orders tied to one promotion.

These sit alongside the four general order tools, which are `orders-breakdown`, `orders-date-breakdown`, `orders-search` and `orders-stats`. Note that `orders-by-day` and `orders-date-breakdown` are listed as two different tools.